Ines, a team lead, likes to read transcripts from her team's Claude Code self-hosted runner sessions to see which files a shell command changed. Lately some Bash commands show no before-and-after view of the files, and she wonders whether something broke.

This is a deliberate change in Claude Code 2.1.330. On the self-hosted runner, Bash commands now skip the file diff when nothing needs it, which means transcripts can lack that diff.

To get every diff back, the setting `bashEditDiffEnabled` has to be set to true in managed settings:

```json
{
  "bashEditDiffEnabled": true
}
```

With that in managed settings, Ines gets every diff again.